**Q: Two ideas for retrying a Claude request from PHP middleware: loop myself, or somehow signal the SDK. Are both supported?**

Both work in the Anthropic PHP SDK. In middleware (your code wrapped around each HTTP request), `$next` is the closure that runs the rest of the chain and sends the request. Calling it several times sends follow-up requests under your own control:

```php
$response = $next($request);
if ($shouldResend) { // your own condition
    $response = $next($request);
}
return $response;
```

The alternative is to throw `Anthropic\Core\Exceptions\RetryableException`, which makes the SDK retry the attempt itself. That route depends on retries remaining. Once they are used up, the SDK throws the same `RetryableException` unchanged, so the calling code should be ready to catch it.